"I gave it an hour on the context, so why does it still complain?" A developer at a knitting pattern shop generates a big pattern collection in one non-streaming call, and the Anthropic Go SDK keeps returning `streaming is required for operations that may take longer than 10 minutes`.

A context deadline has no effect on this check, which is based on `MaxTokens`. To remain non-streaming, pass `option.WithRequestTimeout()` directly to the client or the request:

```go
client := anthropic.NewClient(
	option.WithRequestTimeout(9*time.Minute),
)
```

Any value other than zero silences the error, so the number should be picked to fit the expected response time. An idle connection can still be dropped, and the default HTTP client waits at most 10 minutes for headers unless a custom client is passed with `option.WithHTTPClient()`. Calling `client.Messages.NewStreaming()` is the recommended alternative.